**What the Code session sandbox leaves uncovered**

Configuring a sandbox for Code, the embedded Claude Code interface in Claude Desktop on third-party (3P), applies folder and network limits to shell commands, but some things in a session execute beyond it. An administrator handles these differently, by restricting which ones are allowed to run in the first place. The three that need this treatment are hooks, local Model Context Protocol (MCP) servers, and mods.